**Can we preload a team library of skills with the server key before enabling SSO?**

*The plan for our self-hosted Claude Managed Agents server: build everything now with the shared key, then let developers sign in and use it.*

Callers with the `developer` or `user` role won't see that library. Skills, agents, sessions, vaults, and memory stores made with the server API key before single sign-on count as created by someone else. They're missing from those callers' lists, and requesting one by ID gets the response an unknown ID would get.

Having one developer build the library doesn't solve it either, since neither role can share a resource with another caller or a group. Environments are the exception: both roles can list, read, and run sessions in them.